A university lecturer in Nairobi could not travel to Japan during term and missed Code w/ Claude 2026 Tokyo. Afterward he wondered whether any of it survived for people who were not in the room, because he wanted to catch up before updating his course notes.

Material from the event was recorded. The Code w/ Claude pages on claude.com name three kinds of content captured in Tokyo: keynotes, demos, and conversations with the teams behind Claude. They describe these as "Recorded at Code w/ Claude 2026 Tokyo and ready to replay." The lecturer can therefore watch the recordings after the fact, starting with the keynotes and then replaying the demos and team conversations that bear on what he teaches.